A platform engineer at a startup, Lena, manages infrastructure as code and wants her staging workspace in Claude Console capped from a deploy script. Her draft gives staging a daily ceiling and leaves production uncapped by sending no amount.

Set Spend Limit, the beta Claude API method `POST /v1/organizations/spend_limits`, lets a Claude Console organization set `organization` limits and `workspace` limits, but three conditions change her plan. First, these limits are monthly, so a daily ceiling is not available for them. Second, they always carry an amount, so each request needs a figure such as `"50000"` ($500.00 for an organization billed in USD). Third, setting them through the API is in an early access preview. Lena requests access by contacting her Anthropic account team, then has the script send a monthly amount for the staging workspace.